Numbers were never Gwen's strength. She opened her pottery studio to teach ceramics, and her monthly spreadsheet mostly sits unread because she assumes that analyzing data with AI is for people who already understand it.

According to Claude Academy's AI Fluency for Small Businesses course, AI can help even if you aren't data-savvy. It names three kinds of help:

- **Brainstorming:** Gwen can ask for ideas about which questions to put to her class sign-up numbers.
- **Spreadsheet formulas:** she can describe the monthly total she wants and ask for a formula that produces it.
- **Plain-language explanations of your numbers:** she can ask what a shift in her revenue means in everyday words.

The course's other advice still applies to her. Gwen removes identifying details such as student names before sharing the sheet, and she verifies the answers against what she knows about her studio.